**Why an agent definition has nowhere to configure thinking**

A developer who looks for a `thinking` field while writing an agent definition for Claude Platform's Managed Agents will not find one. Thinking, meaning Claude's reasoning ahead of its answer, is permanently on in that product, so nothing needs to be added to enable it. The configuration belongs to Managed Agents rather than to the definition that the developer writes.